An appropriate error stating that the dialect is not supported is what a Model Context Protocol (MCP) client or server MUST return on meeting a schema written in a JSON Schema dialect it cannot handle. This graceful failure belongs to the validation rules of MCP 2026-07-28. Under those rules, the dialect that governs a schema is the one it declares through `$schema`, or else the default, JSON Schema 2020-12. Authors MUST supply schemas that are valid in the governing dialect, and both clients and servers MUST check schemas against it.